**Rewriting a TypeScript service in Go. Is there a rule of thumb for translating Claude Managed Agents method names, or do I look up each one?**

A short set of rules covers most of it. Turn `client.beta` into `client.Beta`, capitalize each name, and rename three verbs: `create` becomes `New`, `retrieve` becomes `Get`, and `stream` becomes `StreamEvents`.

| Python / TypeScript | Go |
| --- | --- |
| `client.beta.vaults.credentials.create` | `client.Beta.Vaults.Credentials.New` |
| `client.beta.environments.retrieve` | `client.Beta.Environments.Get` |
| `client.beta.sessions.threads.events.stream` | `client.Beta.Sessions.Threads.Events.StreamEvents` |
| `client.beta.sessions.resources.add` | `client.Beta.Sessions.Resources.Add` |

Verbs such as `update`, `list`, `delete` and `archive` only gain a capital letter. The gap to plan for is deployments and deployment runs, whose Go names are not yet documented, so check the Go SDK repository before porting those calls.